**Q: I'm new to design reviews. What actually goes into the write-up that the trade-study-report skill in Claude for Manufacturing produces?**

The write-up is a decision memo, the document that gets read in the review and defended afterward. It has five sections:

- **Recommendation:** the chosen option, stated plainly in the first line.
- **Reasoning:** why it was chosen, grounded in the scored comparison.
- **Sensitivity finding:** whether the result is stable or fragile, and at what weighting it flips.
- **Ruled-out options:** each one with its specific cause, such as being disqualified or never winning under any plausible weighting.
- **Residual risks:** what the recommended option still carries, even after winning.

The sensitivity finding is always present, and the skill says residual risks are not optional either.